**Interview question with a model answer: configuring sessions in Claude Managed Agents (Java SDK)**

**Question.** A Java backend starts hundreds of Claude Managed Agents sessions a day through the beta API under `client.beta()`. Where do the model, system prompt and tools live, how does a session find them, and what would you do if one customer demo needed a different tool set?

**A strong answer.** "Those three settings live on the agent, which is a persistent object. So `client.beta().agents().create()` comes first: a session needs an agent that already exists. I would create it once, save the returned ID, and supply that ID to every later `client.beta().sessions().create` call.

"On the session builder I have two ways to point at the agent. One is the ID form, `.agent(agent.id())`. The other is a typed object built through `BetaManagedAgentsAgentParams.builder()...build()`.

"For the demo I would use the `agent_with_overrides` form of the session's `agent` field. It lets a session override the model, the system prompt or the tools, and the override applies to that session only. The other sessions that day keep running on the agent's own configuration."

**Weak answers to listen for.**

- *"Skip the agent and put the model on the session."* Overrides still presuppose an existing agent, so creating one remains the required first step.
- *"Create a fresh agent for each incoming request."* Agent creation should stay out of the request path, since a single stored ID serves all of the sessions.
- *"An override becomes the new default."* Its effect ends with the session that carried it.